To make the v1 upgrade of an agent nothing more than a swap to the real MCP server and vault, the earlier version can stand in for its connector with a mock. That mock is either a stubbed custom tool or an outbox that collects schema-true payloads. Patterns for both, along with typical endpoint schemas, are in `references/mock-connectors.md`, a reference file of the launch-your-agent skill, which helps founders build on Claude Managed Agents from Claude Code.